Raising effort on Claude Fable 5 often yields excellent verification behavior, sophisticated reasoning and the most rigorous output. Effort is the setting that balances intelligence, latency and cost. The drawback shows up on routine work, where Claude Fable 5 at higher effort can collect more context and deliberate longer than the task calls for.